A Claude Code self-hosted runner behind the self-hosted Agent Proxy (public beta) accepts little inbound traffic. Allow its health port, 8080 unless you set `--health-port`, from probes and monitoring. Allow port 9464 from monitoring that scrapes session metrics at capacity 1. On a VM, allow SSH if you need it, and only from the network you connect from. Block other inbound traffic.